**Opening a whiteboard, broadcasting and logging in the Zoom Video SDK for Web**

A whiteboard is controlled by `startWhiteboard(options?)` and `stopWhiteboard()`, found through `client.getWhiteboardClient()`. Broadcasting uses `startBroadcast()` and `stopBroadcast()` from `client.getBroadcastStreamingClient()`. Real-time media streams use `startRealTimeMediaStream()` and `stopRealTimeMediaStream()`, with a singular "Stream" in the method names and a plural in the getter, `client.getRealTimeMediaStreamsClient()`. Logging through `log(...)` and `setLogLevel(level)` comes from `client.getLoggerClient(options?)`. The mapping is taken from the Zoom plugin's navigation guide.

```js
const client = ZoomVideo.createClient(); // the VideoClient singleton
client.getWhiteboardClient().startWhiteboard();
client.getBroadcastStreamingClient().startBroadcast();
client.getRealTimeMediaStreamsClient().startRealTimeMediaStream();
client.getLoggerClient().setLogLevel(level);
```